`google.oauth2.id_token.fetch_id_token` can supply the Google identity token for Workload Identity Federation with the Claude API in Python. Its first argument is a request object made with `google.auth.transport.requests.Request()`, and its second is the audience, here `https://api.anthropic.com`. Wrapped in a function, it becomes the token provider that a Google Cloud workload passes to the Anthropic Python SDK as `identity_token_provider`.

```python
import google.auth.transport.requests
import google.oauth2.id_token


def fetch_google_identity_token() -> str:
    request = google.auth.transport.requests.Request()
    return google.oauth2.id_token.fetch_id_token(request, "https://api.anthropic.com")
```